**Q: Need wording to make Claude style a company digest like a British newspaper. Got an example?**

Claude Academy's example prompt for a company newsletter uses this paragraph:

```
Go for a British newspaper aesthetic: no gradients, shadows, rounded corners, or bright colors. Print-like typography with tight leading. Include institutional publishing elements—standfirsts, pull quotes with left borders, desk attributions, sourced charts using Chart.js. This should look hand-crafted by an editorial designer.
```

It first rules out four effects (gradients, shadows, rounded corners and bright colors), then asks for tight leading, which means close line spacing. The named elements are standfirsts (short introductions beneath headlines), pull quotes with left borders, desk attributions crediting each story, and Chart.js charts with their sources. Leave out descriptive phrases like these and Claude may default to more basic formatting.